**Claude Compliance API: conversations and activity feed on Claude Enterprise**

The Claude Compliance API gives Claude Enterprise organizations access to conversation content, which includes chats, uploaded files and projects. It also provides activity feed events. On Claude Enterprise, those events cover user logins, admin actions and configuration changes. Security and compliance platforms that integrate with the API use this data to let a team monitor Claude activity in its existing tools.